A test program that opens a throwaway session in Claude Managed Agents (beta) will want to remove it at the end of the run. All it needs is the `session.ID` kept from creation and a `context.Context`. In the Anthropic Go SDK that ID goes in as the second argument, an empty params struct follows, and the returned error shows whether the removal failed. The method is `client.Beta.Sessions.Delete`.

```go
if _, err := client.Beta.Sessions.Delete(ctx, session.ID, anthropic.BetaSessionDeleteParams{}); err != nil {
    panic(err)
}
```